Keyword tagging at a real estate brokerage reads only the arguments of Claude's tool calls. It misses a listing description that Claude clearly sent through a connector during a cloud session.

In some organizations, Claude can pass connector text through a file instead of writing it into the conversation. When that happens, the words move to a different spot in the Compliance API transcript: the `tool_result` block normally ends with extra `text` entries that hold them. A tagger that looks at `tool_use` inputs alone never sees those entries, so it has to scan tool inputs and tool results together.

"Normally" matters, because the entries can be missing in some cases, such as a denied call. They appear in transcripts from the remote session messages endpoint, which Claude Enterprise organizations can call. Local session transcripts, from sessions on users' machines, do not include them.